Customers install a release-notes generator in their own cloud accounts: some on Microsoft's, some on Google's, some on Amazon's. Its developer wants Claude to update files in each repository and fears he must write a custom editing scheme per provider.

Claude Platform's text editor tool covers all of them. It lets Claude view and modify text files, and it is available on every model through the Messages API on these platforms:

- Claude API
- Amazon Bedrock
- Amazon Bedrock (bedrock-runtime)
- Claude Platform on AWS
- Claude Models on Google Cloud (Anthropic managed)
- Claude Models on Google Cloud (Google managed)
- Microsoft Foundry

Its status is stable on each. The tool is declared with type `text_editor_20250728` and name `str_replace_based_edit_tool`, and it runs client-side, so the generator's own code carries out the file operations.